Carla is the only IT person at a design agency. She wants everything the desktop app reports, from chats to coding sessions to the app's own events, to land in a single place with one server to maintain.

Claude Desktop on third-party (3P) can send all of this to one OpenTelemetry collector. The `otlpProtocol` key selects the transport for the export: `http/protobuf` (the default), `http/json`, or `grpc`. To receive the streams from the Claude tab, Code sessions, and the app with one collector, Carla uses `http/protobuf` and points `otlpEndpoint` at the collector's OTLP/HTTP receiver, conventionally on port 4318:

```json
{
  "otlpEndpoint": "https://otel-collector.example.com:4318",
  "otlpProtocol": "http/protobuf"
}
```

The receiver must accept both the protobuf and JSON encodings, as an OpenTelemetry Collector does by default, because the app's own `claude-desktop` stream always uses `http/json`.